**If I send a new `model` object in a Managed Agents agent update and leave out `effort`, does my effort setting survive?**

That depends on the model `id`. In Claude Managed Agents (beta), `model` in an update replaces the stored object entirely, and `effort` is the single field handled differently.

With the same `id` as before, leaving out `effort` keeps the level already stored. An agent on `claude-opus-5-6` at `high` stays at `high` after you send `{"id": "claude-opus-5-6", "inference_geo": "us"}`.

With a different `id`, a missing `effort` falls back to the default of the new model. To hold a particular level while switching to `claude-opus-5-6` from another model, state it: `{"id": "claude-opus-5-6", "effort": "high"}`.